Where to keep Zoom OAuth tokens depends on the flow that produced them. Persistent storage in a database is listed for User OAuth and Device Flow. Ephemeral storage in Redis is listed for Server-to-Server (S2S) OAuth and the Chatbot flow, whose tokens last 1 hour and come with no refresh token. These storage choices appear in the comparison table of the OAuth flows guide in the Zoom plugin for Claude, in Anthropic's knowledge-work-plugins repository.